**How the advisor tool divides the work**

Claude's advisor tool pairs with a cheaper driver model, the model that runs the task. The driver handles a workload made up mostly of routine cases and consults through the tool on the few hard ones. The pattern depends on a cheap signal that gates the consult. Where no such signal exists, the driver must spot hard cases by itself, and that is grounds for skipping the pattern or treating it warily.